**I finished the sandbox migration, so why are there still API keys in there?**

*I followed every step for moving Claude API calls out of our `limited` cloud sandbox in Claude Managed Agents. I expected zero keys afterwards, but a search for `sk-ant-` still gets hits. Did I miss a step?*

Not necessarily. In Claude Managed Agents (beta), the migration steps for `limited` cloud sandboxes remove only the API keys that another organization owns. Two kinds of keys stay in place: those of the session's organization, which is the one that runs the session, and those of your trusted organizations, meaning organizations you added to the list whose credentials work in your sandboxes. Check who owns each remaining key. If every owner falls into those two groups, the removal step is complete, and clearing those keys is a separate job.